Social posts and job listings are two kinds of data that a B2B prospecting and recruiting plugin brings to Claude. Four tools cover social posts: `crustdata_get_twitter_posts`, `crustdata_social_posts_v2`, `crustdata_social_posts_by_keyword_v2` and `crustdata_social_post_search`. Jobs are handled by a pair, `crustdata_job_search_live` and `crustdata_job_search`. All six are named in the tool list for Crustdata in the Claude marketplace.